"For the conversation" is the conditional final section of the briefing template in `matter-briefing`, a litigation-legal skill in Anthropic's claude-for-legal repository. It is included only if the user gives a purpose, as in "brief me before the call with outside counsel". In that case Claude is told to tailor it to the meeting, with questions to ask, decisions to get and updates to extract. If no purpose is given, the section is left out.